**Getting the number of findings and the results file**

How many security findings a review produced, and where the results JSON file sits, are the two pieces of information that Anthropic's claude-code-security-review GitHub Action exposes as action outputs. The total number of findings is reported under the name `findings-count`, while the path to the JSON file is reported under the name `results-file`. The README documents no other outputs.